# Reference card: four optional Messages request fields

Scope: Claude Models on Google Cloud (Anthropic managed), the platform Anthropic operates on Google Cloud. The snippets are fragments of a request body.

## `speed`

Turns on fast mode. For Claude Opus 5.5, add it to a plain Messages request:

```json
{ "speed": "fast" }
```

Leave out the `fast-mode-2026-02-01` beta flag. The field alone is enough for this model here.

## `inference_geo`

Controls data residency, meaning where inference runs.

```json
{ "inference_geo": "us" }
```

A request without the field runs as `"global"`. The value `"us"` selects US-only inference at 1.1x the price. It applies to the one request that carries it, and there is no workspace-wide switch to flip, because the workspace's geo settings are read-only.

## `fallbacks`

Server-side fallbacks are in beta on this platform, and that includes the `"default"` form on Claude Sonnet 5.5:

```json
{ "fallbacks": "default" }
```

The `"default"` form uses the beta `server-side-fallback-2026-07-01`. Should the API reject the field, delete it from the request and use `BetaRefusalFallbackMiddleware` from the SDK in its place.

## `eager_input_streaming`

This field belongs to fine-grained tool streaming, which is generally available here. A 400 caused by the field is still possible, and the remedy is to leave it off.

## Summary

| Field | Status here | Watch for |
|---|---|---|
| `speed` on Claude Opus 5.5 | Supported | No beta flag |
| `inference_geo` | Supported | 1.1x price for `"us"`, set on each request |
| `fallbacks` | Beta | Middleware if rejected |
| `eager_input_streaming` | Supported | Omit after a 400 |